Starting over is one way out when a conversation keeps getting blocked by an organization's policy. Someone in Claude Code types `/clear`. Someone in claude.ai begins a new chat. A Cowork user picks **New task**, and this is the right choice there whenever the blocked material sits in a file or a message earlier than the latest one. The exact steps are specific to each app. These blocks come from Inference hooks, through which a Claude Enterprise organization's AI security server allows or denies governed requests before inference runs.